Whenever an internal review comes up, a developer on a company's security team emails employees and asks them to paste their Claude conversations into a shared document. The results arrive late and incomplete, and he would rather pull the records with a script for one person and one stretch of dates.

The Compliance API, part of the Claude Enterprise plan, is built for this. It provides programmatic access to Claude usage data, including activity logs, chat histories, and file content, and it can filter by user and by time range. He can narrow a request to the employee and the period under review.

Enterprise also has an Analytics API, but that one returns aggregated engagement and adoption metrics, so it isn't the tool for retrieving chat histories or files.